An unattended Claude Managed Agents (beta) run still has to answer tool calls that pause for approval, and with no one watching, the answer is to deny them. Allowing all paused calls is never the right policy. The choice lives in an approval function of your own, such as `Approve`, which can prompt a person or check a rule you define. In C# it receives the tool name and the call's input as an `IReadOnlyDictionary<string, JsonElement>`, both taken from the streamed tool use event:

```csharp
bool allowed = Approve(call.Name, call.Input);
```